To check from a shell what every RBAC Role grants for one Connector in a Claude Enterprise organization, send a GET request with the version header, the beta header (omitting it yields `404`) and an `Authorization` header:

```bash
curl https://api.anthropic.com/v1/organizations/connectors/$CONNECTOR_ID/rbac_roles \
    -H 'anthropic-version: 2026-10-21' \
    -H 'anthropic-beta: ce-connectors-2026-09-16' \
    -H "Authorization: Bearer $ANTHROPIC_API_KEY"
```

This command reaches the List Connector RBAC Roles endpoint of the beta Claude Connectors API.